**Self-test: vaults and OAuth credentials in the Claude Managed Agents Java SDK**

Background for all four exercises: a vault keeps credentials for MCP (Model Context Protocol) servers, and its methods are reached through `client.beta().vaults()`.

**1. A colleague imports `com.anthropic.models.beta.vaults.CredentialCreateParams`. What is wrong?**

The package. `VaultCreateParams` is the class found in `com.anthropic.models.beta.vaults`. `CredentialCreateParams` lives in `com.anthropic.models.beta.vaults.credentials`, together with `CredentialUpdateParams` and the parameter classes whose names start with `BetaManagedAgentsMcpOAuth`.

**2. Name the builder for a new OAuth credential's `auth`, and the four values it takes.**

The builder is `BetaManagedAgentsMcpOAuthCreateParams.builder()`. It accepts the server address in `mcpServerUrl`, the token in `accessToken`, the expiry in `expiresAt`, and the refresh settings in `refresh`.

**3. Write that `auth` object for Slack, with refresh settings that include a client secret.**

```java
var auth = BetaManagedAgentsMcpOAuthCreateParams.builder()
    .mcpServerUrl("https://mcp.slack.com/mcp")
    .accessToken("xoxp-...")
    .expiresAt(OffsetDateTime.parse("2026-04-15T00:00:00Z"))
    .refresh(BetaManagedAgentsMcpOAuthRefreshParams.builder()
        .tokenEndpoint("https://slack.com/api/oauth.v2.access")
        .clientId("1234567890.0987654321")
        .scope("channels:read chat:write")
        .refreshToken("xoxe-1-...")
        .clientSecretPostTokenEndpointAuth("abc123...")
        .build())
    .build();
```

The refresh builder takes `tokenEndpoint`, `clientId`, `scope` and `refreshToken`. In this example both Slack scopes are written in one string. The secret is passed through `clientSecretPostTokenEndpointAuth(...)` on the same refresh builder, not on the outer auth builder.

**4. Which call archives the vault held in a variable named `vault`?**

The answer is `client.beta().vaults().archive(vault.id())`. The method is on `vaults()` itself and receives the vault's ID.